Marisol runs the website for a community theater. The season schedule looks tidy on her laptop, but patrons keep telling her it is unreadable on their tablets, and she is tired of changing styles, checking and changing them again. She wants a guide to getting layouts right with help from an AI tool.

Anthropic published such a guide on claude.com on October 10, 2025, under the title "Build responsive web layouts". Responsive layouts are pages that adapt to different screen sizes. The article's stated aim is to "Generate responsive designs that work across all devices, without the trial and error." It covers two products, Claude apps and Claude Code. It first reviews how developers usually build these layouts by hand, then explains how to generate layouts with Claude.ai and refactor existing ones with Claude Code. The listed reading time is 11 minutes.